**The folder was deleted during disk cleanup**

Freeing up space on her laptop, Amara, a data engineer, removed several old directories under `.claude/worktrees/`. A week later she resumes one of those Claude Code conversations interactively to ask a follow-up question, and it opens with:

```text
Your worktree <path> no longer exists
```

This message needs no action. A worktree is a separate git working directory that gives a session its own copy of the files, and the one this session used has been removed. Claude Code continues the session in the current directory and clears the worktree binding, the tie between the session and that directory. The clear is recorded in the transcript, unless transcript writes are suppressed, in which case Claude Code re-checks on a later resume.

One change matters to Amara: the session now runs without isolation, in the directory she launched from, with no separate copy of the files.